The road trip planner quickstart, found at `managed-agents/roadtrip-planner` in the anthropics/claude-quickstarts GitHub repository, is a Next.js chat demo built on a Claude Managed Agents session. It has no user accounts. A cookie ties one browser to one session and does nothing beyond that, so the README says to run it on localhost. Three protections are built in: a session ownership check, a check that `/api/*` requests come from the app's own page, and validation of the `model` override. All three need to stay in any fork. Real authentication belongs in front of all four routes before the app is exposed beyond the local machine.